**Beginner here. My refund tool should only be called after Claude has thought about whether the order qualifies. How do I set that up without getting malformed arguments?**

Set `tool_choice`, the Claude API parameter that controls tool selection, to `auto`. Then say in the prompt when Claude should call the refund tool. That combination lets Claude think before the call. Avoid forcing the call with `any` or `tool`: adaptive thinking then produces no thinking block, and the deprecated extended thinking returns a 400 error. The values `auto` and `none` work under both kinds of thinking.

Argument shape is handled by separate features. Strict tool use and structured outputs are the ones to use when the shape of the tool input or the answer must be guaranteed.